**We lost a customer's OAuth tokens, so I had them re-approve `billing:attribution offline_access`, the same scopes as before. The code exchange came back `invalid_grant`. Did I break their link?**

The link is intact. In Linked billing, the Claude Platform OAuth beta feature for billing Claude API usage to a customer's organization, this result is expected: when a connection already has `billing:attribution offline_access` and the customer approves exactly those scopes again, the code exchange returns `invalid_grant` and leaves the connection unchanged.

Re-approval won't get you new OAuth tokens for this scope combination. Unlink the customer first, then have them link again. A connection with `billing:attribution` alone behaves differently, since approving that scope again returns a new access token under the same connection ID.